**Q: We want a nightly export of who is in which Claude Enterprise group, plus roles and invites. Do I have to stack several read scopes on the key, or is there a single one?**

A single scope covers it. An Enterprise Admin API key with `read:org_audit` can call every user management `GET` endpoint in the Admin API for a Claude Enterprise (claude.ai) organization: members, invites, groups, group members and custom roles.

Without it, you would combine `read:members` (members and invites, also accepted by the custom-role endpoints) with `read:rbac_groups` (groups).

The `read:org_audit` scope is read-only, so it does not cover `POST` or `DELETE` requests. If the job later has to send invites or remove members, it needs `write:members`, and changes to groups need `write:rbac_groups`.